**Admin API keys on Claude Models on Google Cloud (Anthropic managed)**

Admin API keys don't work with Claude Models on Google Cloud (Anthropic managed), and neither do other API keys. The Admin API itself remains available there for workspaces, but callers authenticate with Google Cloud credentials. This offering is the Claude API run by Anthropic, with Google Cloud handling access and billing.